A translation agency's portal saves whatever documents its Claude agent produces, building each local path from the name attached to the file. A code reviewer asks who picks those names.

For Claude Managed Agents session files, `file.Filename` was chosen by the agent or by the uploader, so the portal doesn't control it. A C# client should save each download under `file.ID`, and keep the filename for display:

```csharp
var outDir = Directory.CreateDirectory(Path.Combine("session_files", session.ID));
using var download = await client.Files.Download(file.ID);
await using var target = File.Create(Path.Combine(outDir.FullName, file.ID));
await (await download.ReadAsStream()).CopyToAsync(target);
Console.WriteLine($"{file.ID} {file.Filename}");
```

Here `file` is a downloadable item from `client.Beta.Files.List`, scoped to the session with `ScopeID` and the `managed-agents-2026-04-01` beta value. The printed line pairs each saved ID with its original name.